**Q: Claude Tag, Get Bundle Target, 404. Causes?**

Two situations produce that status. A Bundle Target represents a Claude Tag Bundle's attachment to a Slack channel or workspace, and Get Bundle Target in Anthropic's beta Organization API returns one of them:

```http
GET /v1/organizations/claude_tag/bundles/{bundle_id}/targets/{target_id}
```

The first cause is a mismatch: `target_id` identifies a Bundle Target that belongs to another Bundle, not the one named by `bundle_id`. The second is that the Bundle Target was detached. Check that the two identifiers in the path belong together, and then check whether someone detached the Bundle from that channel or workspace.